When a departing analyst's account comes up for deletion, a market research company's admin tool should first list that one person's claude.ai chats. Today it downloads the whole company's list and discards nearly all of it.

The Compliance API chat list (Claude Enterprise organizations only, scope `read:compliance_user_data`) can be scoped to named people. It accepts 1–10 `user_ids[]` values, obtained from List organization users. The same form suits a legal hold on named custodians.

```bash
curl --fail-with-body -sS -G \
  "https://api.anthropic.com/v1/compliance/apps/chats" \
  -H "x-api-key: $ANTHROPIC_COMPLIANCE_ACCESS_KEY" \
  -H "anthropic-version: 2026-10-21" \
  --data-urlencode "user_ids[]=user_01WxYzAbCdEfGhJkMnPqRsTu" \
  --data-urlencode "created_at.gte=2025-06-01T00:00:00Z" \
  --data-urlencode "limit=100"
```

User-filtered queries always sort by `created_at`, and passing `order_by=updated_at` returns a 400 error. They support paging in both directions, with `after_id` and `before_id`, and they are the only form that accepts `project_ids[]`.